**`self_hosted` environments and the model setting**

A `self_hosted` environment in Claude Managed Agents (beta) determines where tool calls execute, and it is not the place to choose a model. The model is configured on the agent. Any Claude model available in Managed Agents can be used with a self-hosted sandbox. The supported list includes `claude-fable-5-2`, `claude-mythos-5-2`, `claude-opus-5-6`, `claude-sonnet-5-6`, `claude-haiku-5-5` and `claude-haiku-4-5-20251001`.